Claude 1 models received their deprecation announcement in the Claude Platform release notes of September 4, 2024. That entry pointed readers to the Model deprecations page for more information. Deprecation was a separate event from retirement, which Anthropic reported for the Claude 1 and Instant models about two months later, on November 6, 2024.